With a freshly made certificate authority (CA) already added by an Owner, a developer at a ski resort needs the deployment linking Claude Enterprise to the lift-status server to use it.

This is the MCP tunnel's "Your own CA" option on Docker Compose. In the `setup` service of `docker-compose.yaml`, replace the `--register-ca` line with:

```yaml
      - --ca-dir=/data/own-ca
```

From the deployment directory, copy the CA and run the setup component:

```bash
sudo install -d -m 0700 -o 65532 -g 65532 data/own-ca &&
  sudo install -m 0400 -o 65532 -g 65532 /path/to/ca.crt /path/to/ca.key data/own-ca/ &&
  docker compose run --rm -T setup
```

The log should end with `init completed successfully`; otherwise, correct the setup error. Then move the original `ca.key` from the directory where it was created to your secrets manager, or delete your working copy if you reused a CA. Keep the copy in `data/own-ca`, because setup reads it.